`thinking: { type: "adaptive" }` requests adaptive thinking when passed to `client.messages.create` in the Anthropic Ruby SDK. The Claude API response is then read by switching on each block's `type` Symbol: a `:thinking` block exposes `block.thinking`, and a `:text` block exposes `block.text`. This example uses Claude Opus 5.6.

```ruby
message = client.messages.create(
  model: :"claude-opus-5-6",
  max_tokens: 16000,
  thinking: { type: "adaptive" },
  messages: [{ role: "user", content: "Solve: 27 * 453" }]
)

message.content.each do |block|
  case block.type
  when :thinking then puts "Thinking: #{block.thinking}"
  when :text then puts "Response: #{block.text}"
  end
end
```